A turn that stops and leaves the session idle is what a developer observes when a safety classifier declines an agent's response on Claude Platform. Any Managed Agents session can meet this outcome, since refusals there are always on and apply to all models. Managed Agents support carries the Beta status and is listed for two platforms, Claude Platform on AWS and the Claude API. A client that follows the session's stream learns that the refused turn is over when it receives the event named `session.status_idle`.